A backend developer at an energy supplier keeps breaking off from her code to check on Apache Airflow. She looks at which pipelines exist, starts a run, reads why a task stopped, then tries to recover her train of thought. She would rather do all of it from the terminal.

The Astronomer Data Agents plugin for Claude provides a CLI (command-line interface) tool named `af` for terminal-based Airflow interaction. Its marketplace listing gives these examples of what the commands do:

- listing DAGs, which are Airflow's pipeline definitions
- triggering runs
- inspecting task logs
- checking environment health

The listing says all of this happens "without leaving your coding session", which addresses the interruption she wants to remove. The `af` tool is one part of the plugin, which also includes an Airflow MCP server and 22+ specialized skills.